The always-allow server gives Claude Enterprise organizations a push-based route to their transcripts. It is an Inference hooks endpoint that returns `{"action": "allow"}` for every request and keeps what it was sent. Because Anthropic calls the endpoint with the conversation transcript for each governed request, the archive fills in real time. The alternative it stands in for is polling the Compliance API, where the organization's own system has to go and ask.